**New to this. Connecting my work Google account to Claude gives "Access blocked: your institution's admin needs to review Claude for Google Drive." What do I tell IT?**

Your organization's Google Workspace admin may need to allow Claude as a trusted application. The same fix is worth trying when Claude's Google connectors fail in a Workspace organization without that message. Send the admin these steps:

1. Navigate to Security > Access and data control > API controls > Manage third-party app access.
2. Click "Add app," then select "OAuth App Name."
3. Search for "Claude" and set it as "Trusted."

Google's policy takes approximately 15 minutes to propagate, so wait that long before you try connecting again.